**Who owns the AI Fluency for educators material? I assumed Anthropic holds it alone, all rights reserved.**

That assumption is off on both counts. The copyright notice for the Claude Academy course "AI Fluency for educators" reads "Copyright 2025 Rick Dakan, Joseph Feller, and Anthropic," so it names three holders. Dakan is a professor at Ringling College of Art and Design and Feller is a professor at University College Cork, and the course is based on their AI Fluency Framework. The course is released under the CC BY-NC-SA 4.0 license, so check that license's terms for any use you have in mind.